The label `cma.anthropic.com/sandbox-node=true` marks a Kubernetes node as a sandbox node when self-hosted Claude Managed Agents runs under `runc`, the standard container runtime. Every sandbox node gets it. The RuntimeClass named `runc`, which selects the runtime and the nodes for sandbox pods, finds the marked nodes through this part of its definition:

```yaml
scheduling:
  nodeSelector:
    cma.anthropic.com/sandbox-node: "true"
```

The value is written as the quoted string `"true"`. This excerpt leaves out the `tolerations` list, which the complete `scheduling` block also contains.